Content that even the primary owner has never seen is readable through Claude's Compliance API by a key holding one particular scope. In each organization the Compliance Access Key covers, it can read all chats, files, projects, and session transcripts. The same grant includes messages, session metadata, organization users, user preferences, and group members. That scope is `read:compliance_user_data`, selected when an owner in a Claude Enterprise tenant creates the key. A key carrying it belongs in a secrets manager.